The Domino's India plugin for Claude supports four activities, according to its Claude marketplace listing: browsing the latest menu, customising a meal, unlocking offers and placing an order. The listing names quick lunches, late-night cravings and weekend celebrations as occasions for using it. These capabilities are the listing's own description of the plugin, which is available for ordering in India only.